A cloud session in Claude Code starts from a fresh clone of your repository, and it does not read the `~/.claude/` directory on your machine. A session that runs on your own machine behaves differently: it reads your local CLAUDE.md instructions, your settings, and your skills. Where the session runs therefore decides whether the configuration stored on your computer is picked up.